Late in the evening, an on-call engineer hears that the embedded Zoom meeting on a webinar site will not start. He has only a terminal and wants to know whether the server side is even responding properly.

The Meeting SDK runbook in the Zoom plugin of Anthropic's knowledge-work-plugins repository supplies two copy-and-paste validation commands, both built on the app's base URL in `MEETING_SDK_BASE_URL`:

```bash
# 1) Verify signature endpoint responds with JSON
curl -sS -i "$MEETING_SDK_BASE_URL/api/signature"

# 2) Verify app page is reachable and returns HTML
curl -sS -i "$MEETING_SDK_BASE_URL"
```

The first checks that the endpoint that issues the Zoom Meeting SDK signature answers with JSON. The second checks that the app page is reachable and returns HTML. The expected result is valid JSON and valid HTML, and a generic 404 or 502 page from either command means that the check failed.